**Q: I'm new here and was asked to look at running Claude Managed Agents on our own servers. How do I get in? Is there a signup form?**

Access to self-hosted Claude Managed Agents comes through your Anthropic account team, so contact them to request it.

First check whether you need to ask at all. If you belong to a Claude Console organization that already has access, sign in to the Claude Console at https://platform.claude.com and switch to that organization. The switch is part of the process: the organization that you have selected should be the one that was given access. If you had a self-hosted documentation page open beforehand, reload it after switching.